**An `mcp_tool_listing` block, field by field**

`mcp_tool_listing` has three top-level fields: `type`, `mcp_server_name` and `tools`. The MCP connector (beta) returns it in Messages API responses under `mcp-client-2026-09-15` or `mcp-client-2026-11-21` to report a Model Context Protocol server's tools. Every item in `tools` holds a `name`, a `description` and an `input_schema`.

```json
{
  "type": "mcp_tool_listing",
  "mcp_server_name": "example-mcp",
  "tools": [
    {
      "name": "echo",
      "description": "Returns the text it receives.",
      "input_schema": {
        "type": "object",
        "properties": { "text": { "type": "string" } },
        "required": ["text"]
      }
    }
  ]
}
```